Sakura Vega, a structural biologist, has a protein whose close relatives tell her little: the near matches are all as poorly understood as her own. She suspects that more remote cousins exist and wonders whether she can find them by shape as well as by amino acid order.

mgdb, the metagenomic database plugin in the Claude marketplace, offers both routes. Besides matching a protein to close known relatives, it can search for distant relatives by sequence or by structure. Sakura can have Claude run a sequence search across mgdb's proteins from genomes and metagenomes in public archives, and she can also have it search by structure. Comparing the two result sets gives her candidates from either kind of similarity.